Two requests with different access tokens belong to different authorization contexts, and some MCP (Model Context Protocol) tool listings cannot be reused between them. For such a `tools/list` response, caching MAY still happen inside one context, but the cache MUST NOT be shared with another, so each token needs a cache of its own. A server on the 2026-07-28 schema signals this by setting `cacheScope` to `"private"` in `ListToolsResult`.